About 100 lines is the ceiling for CLAUDE.md, the hot-cache file that Claude consults first when decoding workplace shorthand. Staying below it means including roughly 30 of the most frequent contacts, roughly 30 of the most common acronyms and terms, and no projects other than active ones. The memory-management skill of Anthropic's productivity plugin, in the GitHub repository anthropics/knowledge-work-plugins, calls this convention the "hot 30" rule.